The program-notes assistant for an orchestra shows answers beside a PDF viewer, and tapping an answer should jump to the page that supports it. Before wiring up the viewer, the developer needs to know which fields arrive and how they count.

With Claude API citations enabled on a PDF `document` block, each citation has the type `page_location`:

```json
{
  "type": "page_location",
  "cited_text": "The season opens with a Sibelius symphony.",
  "document_index": 0,
  "document_title": "Season Program",
  "start_page_number": 1,
  "end_page_number": 2
}
```

`start_page_number` is 1-indexed and `end_page_number` is exclusive, so start 1 with end 2 means page 1 alone. The last page covered is the end number minus one. `document_index` counts from 0 across all document blocks in the request, and `document_title` names the document. The viewer can display `cited_text` as the exact quote, and that field is not counted toward output tokens.